Saving only the reply text into the history loses something a long Claude API conversation may depend on. With the compaction beta enabled (server-side summarizing on Fable / Mythos 5/5.1/5.2, Opus 4.6+ and Sonnet 4.6+), a response can hold more than text, and later requests must send that extra piece back. It is the `compaction` block, and appending the entire content array keeps it. In TypeScript:

```typescript
// Keeps every block, including any compaction block
messages.push({ role: "assistant", content: response.content });
```